**I'm fairly new to the Zoom Video SDK, so tell me if I've got this right: I can't just draw everyone's video once when I join, I have to react as things change during the session?**

That's right. Rendering in the Zoom Video SDK is event-driven, according to the session lifecycle reference in the partner-built Zoom plugin from Anthropic's knowledge-work-plugins repository. It asks an app to do three things. First, listen for join and leave events. Second, listen for peer video state changes, meaning other participants turning their video on or off. Third, attach a video element when a peer starts video and detach it when the peer stops. In the reference's canonical order, this event-based rendering comes after `join` and `getMediaStream`.